**Questions about the 3.1% break-even for prompt caching on Claude Fable 5.1**

*What does the figure describe?*
It is the share of paused turns at which the Claude API's 5-minute and 1-hour prompt cache settings cost the same. Anthropic measured 3.1% of turns on a 20-issue triage job on the Claude Fable 5.1 launch snapshot.

*Do the session costs bear it out?*
Yes. On August 26, 2026, a session with no pauses cost $2.42 USD on the 5-minute cache and $3.09 USD on the 1-hour cache. Once 10% of turns paused for 6 minutes, the order flipped to $4.50 and $2.96 USD. With a 6-minute pause on every turn, the 5-minute cache reached $22.89 USD while the 1-hour cache stayed at $3.01 USD.

*Why does the 1-hour cache lose when nobody pauses?*
Its write costs more. At Claude Fable 5.1's launch prices, a million tokens cost $20 USD to write for 1 hour and $12.50 USD to write for 5 minutes. Input was $10 USD, a cache read $0.25 USD, and output $50 USD per million tokens.

*Does the break-even settle the choice?*
No, because it compares only two settings. The third is the 5-minute cache kept warm by keep-alive requests, which re-read the unchanged prefix with `max_tokens: 0`. That setting cost $2.29, $2.36, and $2.62 USD across the same three schedules, the lowest mean in each.

*Why was keep-alive so cheap on this model?*
Claude Fable 5.1 charges 0.025x the input price for a cache read, and its cache writes keep the standard multipliers. Re-reading a prefix thus costs little next to the 1-hour write premium.

*Is there an exception?*
With 45-minute pauses, the keep-alive requests added up to more than the premium.